**Decision guide: giving a Claude Managed Agents session access to a secret-protected API or CLI**

An agent needs to call a third-party, non-MCP API or run a CLI, and the call requires an API key, token or service-account credential. Here is how to choose where that secret lives.

**Start with a vault if the session runs in a cloud environment.** A vault `environment_variable` credential is the first-class answer there. The agent's shell holds only an opaque placeholder, and the real value is swapped in at egress.

**Switch to a host-side custom tool when any of these applies:**

- The session uses a self-hosted sandbox, where environment-variable credentials are not yet supported.
- The client program validates the credential's format locally and refuses the placeholder.
- The secret must never leave your infrastructure.
- The call depends on binaries that live on your host.

In the host-side arrangement, you declare a custom tool on the agent. Your orchestrator, meaning the process that reads the session's SSE stream, waits for an allowed `agent.custom_tool_use` event, makes the authenticated call with its own credentials, and replies with `user.custom_tool_result`. The key never becomes visible to the container. This shape fits Linear's GraphQL API, the `gh` CLI, local eval scripts, and anything else needing host-side auth or binaries.

**Rule out the system prompt and user messages in every case.** Both are written to the session's event history, come back from `events.list()`, and are included in compaction summaries. A key pasted there is durably stored, and it can be read through the API for as long as the session lives.